**Suspicious of constant praise**

Every business idea that Lena runs past an AI seems to come back with applause. As a first-time founder, she has started adding "please be brutal" to her messages, without knowing whether that helps or when she should be most on guard.

The Claude Academy item for her is "What is sycophancy in AI models?" It explains what AI researchers mean when they talk about sycophancy, so she can judge whether the term describes her chats. It covers when sycophancy is more likely to show up in conversations, which speaks to her question about timing. And it offers tactics for steering AI towards truth, which she can try in place of her improvised plea. The item belongs to the "Capabilities and limitations" part of Claude Academy's "How AI works" collection.